**A logo at the top right of a slide, in XML**

At x=10800000 and y=200000 EMUs, a company logo lands in the top-right area of the slide in the example from the Pitch Agent plugin's pitch-deck skill (anthropics/financial-services). Those coordinates go in `<a:xfrm>` within `<p:spPr>`, next to `prst="rect"` geometry. The image content is referenced by relationship ID:

```xml
<p:blipFill>
  <a:blip r:embed="rIdLogo"/>
  <a:stretch>
    <a:fillRect/>
  </a:stretch>
</p:blipFill>
```

A further block, `<p:nvPicPr>`, contains `<p:cNvPr>` and `<p:cNvPicPr><a:picLocks noChangeAspect="1"/></p:cNvPicPr>`. The skill prefers python-pptx for inserting images. In XML, all three blocks belong to the element `<p:pic>`.